**Q: Where does miscellaneous heads-up stuff go in a claude-tag-oncall handoff, like upcoming maintenance or a bad runbook step?**

It belongs under "Notes for next oncall", the last of the five sections in the report template for the `oncall-handoff` skill of Anthropic's claude-tag-oncall plugin. Notes there are dated, concrete and short. The template's examples are planned maintenance, a flaky dependency to distrust, a customer mid-migration, and a runbook step that turned out wrong, given with its correction. Requests that the outgoing oncall fielded get one line, and only if there were enough to form a pattern, such as "access requests ×4, all for the same dashboard `<link>`".